**Q: I put our app's display name in `oauth_app_id`, since that identifies the app. Why is Anthropic rejecting it?**

`oauth_app_id` expects your app's client ID, not its name. In Linked billing (part of Claude Platform OAuth, a Beta Service), a value that isn't formatted as a client ID gets a `400` from both the status check, `GET /v1/user_profiles/{id}`, and the unlink endpoint, `POST /v1/user_profiles/{id}/unlink`. An unlink request body with a correctly formed value looks like this:

```json
{"oauth_app_id": "clid_01ABcDeFgHiJkLmNoPqRsTuV"}
```

Dropping the field doesn't fix the unlink call, because the unlink endpoint also returns `400` when `oauth_app_id` is left out. On the status check, a `400` can also come from a missing beta header.